`use_cache` is an optional boolean on the Claude Messages API web fetch tool, available in versions `web_fetch_20260309` and `web_fetch_20260318`. It sets whether the tool uses cached content. A value of `false` bypasses the cache, so the tool fetches fresh content. Reserve `false` for two cases: the user has explicitly asked for fresh content, or the sources being fetched change rapidly.

```json
{
  "type": "web_fetch_20260309",
  "name": "web_fetch",
  "use_cache": false
}
```